**When Claude Code stops with `This session was started with`**

A scripted Claude Code call that reloads a previous conversation, meaning `claude -p` with either `--continue` or `--resume`, can halt and print `This session was started with`. If you want the conversation to proceed on the account you are signed in to now, rerun the command with `--allow-account-switch` added:

```bash
claude -p --continue --allow-account-switch "query"
```

Check your version first, since this option is available only from Claude Code v2.1.341 onward.